The ranked shortlist in a Claude API cost-optimization report (from `/claude-api cost-optimize`) is a table of candidate cost levers with four required columns:

```
Lever | Type (free win / tradeoff) | Savings ceiling | Data source (measured / usage logs / code estimate)
```

A free win lowers spend without lowering output quality, while a tradeoff exchanges cost for intelligence. The savings ceiling is stated in the unit tier that the available data supports.